**How can an eval script run on real conversations without those conversations being saved anywhere in the project?**

*I'm learning how evals for Claude apps get built, and this part puzzles me. The test cases have to be stored somewhere, don't they?*

Only a pointer to each case needs storing. Put the identifiers of the production inputs in the repo, then have the runner (the script that sends each input through your app) fetch the real content at eval time. Nothing sensitive ever lands on disk. A second route is for the person who owns the data to pull a sample and anonymize it themselves. Both options apply when production data contains PII that can't sit in a repo or falls under a retention policy that forces deletion.